**Walkthrough: Building a Deck in Rogo's Felix**

Felix is the agent orchestrator of Rogo, an AI platform for finance. It runs end-to-end financial workflows, and Anthropic models are available through it, with Claude as one of several frontier models that Rogo uses there. Strib Walker, Rogo's Head of Product, described a typical Felix workflow in a Q&A with Anthropic.

1. **Inputs.** The user starts with some guidance and raw inputs: financials, documents, a banker brief, or other data room materials.
2. **Research.** Research is conducted within the platform.
3. **Data.** Financial data is pulled and substantiated directly from the inputs.
4. **Support.** Supporting materials and backups are built alongside the core narrative.
5. **Assembly.** Rogo shells out the deck and starts populating it with the appropriate inputs.

The output is almost always a deck or a financial model. For that reason, Walker said, Rogo needed structured PowerPoint and Excel output "at institutional quality, not a generic approximation of it."

Data rooms also figure in Rogo's choice of Claude (the integrated models were Claude Opus 4.7 and Claude Sonnet 4.6). Walker said one draw was long-context reasoning over data rooms, multi-year filing sets, transcript archives, and internal research libraries, since reasoning effectively over a fully utilized context window is exactly what diligence and deep research demand.

Walker framed the result for customers as workflows that didn't exist before, not just faster ones. Users can create and iterate on full decks and financial models much earlier in the process, and can explore multiple directions in parallel. He said they often go from skepticism to excitement once something usable emerges, a shift that tends to stick once they validate the results.